A simulator, or any hardware lacking a Secure Enclave, throws `ClaudeError.attestationUnsupported` when a Swift app tries App Attest with Claude for Foundation Models (beta, built for the OS 27 betas). Simulator work therefore stays on an API key:

```swift
ClaudeLanguageModel(name: .sonnet5, auth: .apiKey("..."))
```

A physical device is one requirement of three. The app also needs the entitlement `com.apple.developer.devicecheck.appattest-environment`, which depends on an explicitly registered App ID, and a client ID, issued once its team ID and bundle ID are registered in the Anthropic console. Being public configuration, the client ID can go in the app binary. With all three in place, the app can use `.appAttest(clientID:)`.